Tacking a second city onto a question, as in "What's the weather in Paris? Also check London.", is the weaker way to get multiple tool calls in one Claude API response. Folding both cities into one request works better: "Check the weather in Paris and London simultaneously." A message may also name the behavior directly: "Please use parallel tool calls to get the weather for Paris, London, and Tokyo at the same time." This technique is user message prompting for parallel tool use.